The `legal-hold` skill in the litigation-legal plugin of Anthropic's claude-for-legal repository does not send the hold notice. It drafts a .docx file, and the user sends it by email per house convention. The skill mentions a Gmail/O365 MCP integration that could send directly after user review, but it names this only as a possible future integration.